**Troubleshooting: a 400 error after editing a Claude conversation that contains thinking blocks**

**Symptom.** A Messages API request on the Claude API fails with a 400 error. It sends an earlier thinking block back, and something in the prompt ahead of that block has changed since the previous request.

**Likely cause.** The API runs prefix checks on thinking blocks. A system prompt edit in such a conversation can be rejected on Claude Fable 5.1, Claude Opus 5.5, Claude Sonnet 5.5, and Claude Haiku 5.5.

**Edits to look for.** Anthropic ran a test on November 9, 2026, on Claude Opus 5.5 and Claude Fable 5.2, with adaptive thinking, `high` effort, no caching, one tool defined, `tool_choice` set to `none`, and `prefix_mismatch_behavior` set to `"error"`. In a conversation without compaction, each of these edits drew the 400:

- adding one tool to `tools`
- rewording the system prompt
- removing a text block from an earlier user turn

**"But the conversation was just compacted."** Compaction summarizes the context once it passes a token threshold, and it grants no exemption. With a 50,000-token trigger, a first request of about 55,700 tokens returned a compaction block followed by a thinking block. Sending that reply back with one new user turn succeeded when nothing else changed. Adding a tool or rewording the system prompt brought the same 400. The test counted one conversation of each kind per model.

**"But Anthropic's cache tests edited the system prompt successfully."** The October 2026 cache tests left `prefix_mismatch_behavior` unset, and the API let their failing thinking blocks through. Their success does not show that the edit will be accepted elsewhere.

**What to try.** Compare `tools`, the system prompt, and earlier user turns with the previous request, restore anything that differs, and resend.